A law-school library's developer is exporting a Cowork session in which Claude pulled a long document from a connected app. Next to that step, the export shows a file path and a few opening lines, and the developer suspects the parser of dropping the body.

The parser is fine. Connector text is sometimes kept in a file, and in that case the Compliance API's local session transcript does not return the text with the connector call. The call's `input` shows only a reference to the file. A saved result shows only the file's path and a short preview.

This is how `GET /v1/compliance/apps/sessions/local/{session_id}/messages`, available to Claude Enterprise organizations, represents such a step. The export can record that the connector was called, along with the path and preview, but it should not present the preview as the whole document.